**How can my sync job tell that a chat or a remote session was deleted, using the Compliance API?**

The signal depends on the resource.

A chat that a user deletes in claude.ai stays in the list with its `deleted_at` field populated. Anthropic's Compliance API no longer returns the chat's content, so the listing is what remains.

A deleted remote session (a session that ran in the cloud) drops out of the list entirely. If you saved its identifier earlier and call the messages endpoint for it, you get a 404.

In both cases the content cannot be retrieved after deletion, so anything you want to keep has to be exported to your own archive as you ingest it.